Yuki plans sprints for a payments team. One ticket cannot start until another is finished, and she wants Jira Cloud to record that relationship between them.

Jira calls this an issue link. As the jira-api skill in Anthropic's claude-tag-plugins repository documents it, `GET /rest/api/3/issueLinkType` lists the available kinds: `Blocks`, `Cloners`, `Duplicate`, `Relates` and any custom ones. She checks that list, then creates the link with `POST /rest/api/3/issueLink`. The body names the type, the two issues as `inwardIssue` and `outwardIssue`, and a comment in Atlassian Document Format (ADF), Jira's JSON text tree:

```
POST /rest/api/3/issueLink
{"type":{"name":"Blocks"},"inwardIssue":{"key":"PROJ-1"},"outwardIssue":{"key":"PROJ-99"},"comment":{"body":<ADF>}}
```

Later she can read or remove that single link with `GET/DELETE /rest/api/3/issueLink/{id}`.